On his first Monday as an organization owner, Ravi Nandakumar, who manages a transit planning team, had a short list of Claude for Government settings to adjust for his staff. He clicked around for ten minutes and then messaged a colleague: "Where do I actually change this for the whole team?"

The answer is two steps. First, Ravi opens the organization view of the admin portal. Second, he goes to **Settings > Config**. That path leads to the organization-level Config page, where an organization owner sets product settings for everyone in the organization.

The choice of view matters because Claude for Government also has a Config page at the tenant level. To manage his own organization's settings, Ravi uses the organization view and follows **Settings > Config** from there.